Klaviyo's teams had made more than 7,000 Claude artifacts in 2026 as of December 9 of that year, according to Anthropic's announcement of the Explore page. An artifact is something a person makes by describing it to Claude. Klaviyo's included dashboards for tracking Black Friday and Cyber Monday metrics, internal calculators, and playbooks for handling customer escalations.